**Q&A: Code w/ Claude 2026 San Francisco and the "Agent Battle" workshop**

*Q: Who ran the diamond-mining workshop at Anthropic's San Francisco developer conference, and when was it?*

You mean "Agent Battle: Mine the most diamonds in 45 minutes," a session at Code w/ Claude 2026 San Francisco, which is Anthropic's developer conference. The listed speaker was Matt Roknich of Anthropic. Its session type was Workshop, and it was scheduled for May 7, 2026, from 3:00 PM to 3:45 PM in San Francisco, USA. That slot runs 45 minutes, the same length that appears in the title of the session.

*Q: A friend mentioned an "Agent Battle" at Code w/ Claude in San Francisco. I figured it was a demo where Anthropic staff pitted their own agents against each other while the audience just watched. Is that how it worked?*

No, the billing described something hands-on. "Agent Battle: Mine the most diamonds in 45 minutes," a workshop at Code w/ Claude 2026 San Francisco, was presented as a "head-to-head agent build-off on a shared game harness," meaning that every entrant's agent would play within the same game setup. The participants themselves were to build an agent and submit runs. Watching was part of it too: scores and a live game feed were to stream to a leaderboard on the big screen. The description closed by challenging attendees, "Can you build the top-performing agent in the room?"

*Q: I'm new to all this and missed the San Francisco event. My understanding is that Code w/ Claude is Anthropic's own conference for developers and that I can still watch some of it afterward. Have I got that right?*

Yes, both parts are correct. Code w/ Claude is Anthropic's developer conference, and material from the 2026 San Francisco edition was recorded. Anthropic describes the recordings as keynotes, demos, and conversations with the teams behind Claude, "recorded at Code w/ Claude 2026 San Francisco and ready to replay." Someone who could not attend in person can therefore replay those three kinds of content after the event.